# Where Federal Contract Opportunities Are Posted

Anthropic's Small Business plugin, kept in the GitHub repository anthropics/knowledge-work-plugins, contains a skill called grant-rfp-writer. One of its reference files, `opportunity_sources.md`, explains where federal contract and grant opportunities appear and how to narrow a daily feed to the few worth reading. For federal contracting it names four places to look.

**SAM.gov** is described as the central federal contract opportunity system. It can be searched by NAICS (the classification of the kind of work involved), set-aside type, agency, place of performance and posting date. Of these, the file considers the set-aside filters the most valuable for a small business.

**DLA DIBBS** is the bid board of the Defense Logistics Agency. Volume there is high, turnarounds are short, and most of what is sought is commodity items. The file identifies DIBBS as the feed behind a workflow of 50 bids a week in under two hours a day, and adds a condition: that pace is possible only "because the filter is brutal and the qualification is fast."

**Agency-specific portals** matter because several agencies post outside SAM.gov or ahead of it. The advice is to check directly the portals of the two or three agencies that matter to the organization.

**Prime contractor subcontracting pages** exist because large prime contractors carry small-business subcontracting obligations and publish opportunities. In the file's assessment, small businesses consistently under-work these pages, and the win rate there is often better than when bidding as the prime contractor.